Long answers sometimes exhaust `max_tokens` during an eval of a Claude app and end before they are complete. Averaging them in as failures would penalize the clipping, so the `/claude-api build-eval` report tallies them and computes its means from the remaining rows. The runner keeps the case in `results.jsonl`, records the `stop_reason`, and marks the row by setting `status` to `truncated` in place of `ok`.